Tenants of a lease-summary app get an apology email whenever anything goes wrong with a helper agent, and most of those summaries arrive fine a little later. The developer needs to separate a stumble from a real failure.

In a Claude Managed Agents (beta) multiagent session, each agent runs in a thread, and thread errors reach the session stream as two different events. A retryable error produces `session.thread_status_rescheduled`, which says the thread is rescheduling. An unrecoverable error produces `session.thread_status_terminated`.

The rescheduled event therefore calls for a "retrying" note rather than an apology. The terminated event needs care too, because it is also sent for reasons that are not errors, such as the thread being archived. The app should rule those out, for instance by remembering which threads it archived, before emailing. Both events name the thread through `session_thread_id` and `agent_name`.